**Capacity memo: planning a 40-screenshot computer use task**

*To the team building on Claude's computer use tool (Claude API).*

The task is expected to take 40 turns with one screenshot each. A screenshot adds roughly 1,000–1,800 input tokens, so an untrimmed history would carry about 40,000–72,000 tokens of images by the end. Tokens are only one constraint. The API also limits image count and request size, and a long loop has to shorten its history before reaching either.

**Tool result clearing covers only part of this.** It reduces tokens and leaves thinking valid, but a cleared screenshot is still counted against the image count and request size limits.

**The method depends on the model.**

- On a model with preserved thinking, use on-demand compaction, which is in beta. Pruning, meaning the removal of older screenshots, should be avoided there because it invalidates the thinking that follows.
- On any other model, prune.

**Schedule when pruning.** A reasonable starting point is to prune every 25 turns, keeping the three newest screenshots. Removing several at once protects the prompt cache, whereas dropping one per turn invalidates the cache on every turn.

**Check the schedule against the 20-image threshold.** At one screenshot per turn, 25 turns between prunes takes the request past 20 images, where a stricter limit on each image's width and height applies. Screenshots of 1920x1080 or smaller fit, so a 1280x720 display needs no change. Larger screenshots that exceed the limit should be resized before they are first sent. If a pruning agent does send images over that limit, its interval must be short enough to stay at 20 images or fewer.